Every quarter, a finance associate audits a stack of reports with Claude, and each time she pastes the same saved instructions. What she really wants to keep is the whole sequence of steps that worked last time.

What can be repeated differs across the three approaches in the Claude Agent SDK. With a single agent, the repeatable part is the prompt, which is what she has now. With subagents, the workers a lead agent spawns, it is the worker definitions. With a dynamic workflow, it is the orchestration itself, because Claude writes the plan as a JavaScript script file that she can read, edit, save, and re-run.

From Python she needs `claude-agent-sdk` 0.2.90 or later, the `Workflow` tool in `allowed_tools`, and a prompt that says "use a workflow to…". The many subagents involved raise token use.